**Why not to add up result costs across turns in the Claude Agent SDK**

Summing the cost from every result message in a streaming input call counts earlier turns more than once. In that mode of the Claude Agent SDK, each user turn in the `query()` call produces a result, and two of its fields accumulate over the call: `total_cost_usd`, and the per-model breakdown called `modelUsage` in TypeScript or `model_usage` in Python. Both also include spend restored from a resumed session. Provided that no `/clear`, `/reset`, or `/new` was sent, take the newest result alone. Its dollar amounts are local estimates that can drift from the actual bill.